**Q: My understanding is that Grafana had no AI features until it launched the Claude-powered Grafana Assistant. Is that so?**

That is mistaken. Maurice Rochau, Senior Product Manager at Grafana Labs, said in Anthropic's case study that Grafana's AI evolution progressed in stages. The company started with traditional methods to forecast and detect outliers. It then moved rapidly into generative AI, providing auto-summaries for incidents and explaining flame graphs. Rochau described those tasks as "mostly single prompt, single action, single outcome." The team then recognized that observability challenges needed more sophisticated solutions, ones that could combine context with prompts, execute multiple actions and drive several outcomes at once.